`~/.claude/channels/imessage/access.json` is the access configuration file of the iMessage channel plugin for Claude Code, published in the anthropics/claude-plugins-official repository. It records which conversations the assistant may see. The file does not have to exist. When it is absent, the plugin acts as though the policy were `allowlist` and its lists were empty. In that state the only messages that pass are self-chat, meaning texts that the user sends to their own address.